**Q: I like the idea of Anthropic telling my customers' traffic apart, but doesn't that mean handing over who they all are?**

No. On the Claude API, you can both create and use user profiles without sharing identifying information about your end customers, meaning the customers who reach Claude through your product or platform.

A user profile exists so that Anthropic can distinguish one end customer's traffic from another's and from your own usage. That distinction works through an opaque ID that Anthropic assigns to the profile, which you send with every request made for that end customer. A restriction or ban can then apply to one profile, with no requirement that you disclose identifying details.